A warehouse supervisor is scripting a listing of the shift schedules that live in his team's common drive, and he needs to know what the requests must carry. Working inside a shared drive with the Google Drive API v3 takes extra params, as the google-drive-api skill in Anthropic's claude-tag-plugins repository spells out.

The listing call, `files.list`, needs four of them: `driveId`, `corpora=drive`, `includeItemsFromAllDrives=true` and `supportsAllDrives=true`.

```
GET /files?driveId={driveId}&corpora=drive&includeItemsFromAllDrives=true&supportsAllDrives=true&fields=files(id,name)
```

Once he has a file's ID, the per-file calls that accept the param, namely get, update, copy, delete and download, need `supportsAllDrives=true`. The exception is `files.export`, which converts a Google Workspace file to another format and does not take that parameter. When he exports a schedule spreadsheet to PDF, he leaves `supportsAllDrives` off.